**Q: Claude Fable 5.2 is called the frontier model. What kind of work actually justifies it?**

Two situations point to it. The first is the nature of the job: demanding reasoning, or long-horizon agentic work. The second is evidence from your own evals. If you have run the newest Claude Opus model at higher effort and it still falls short of your quality bar, Claude Fable 5.2 is the model to move to. In that second case, note the order: raise effort on Opus and measure the result before concluding that you need Fable 5.2.

Claude Fable 5.2 also comes with data retention requirements. Check them before you try the model, even for a first experiment.